**Console or API? Comparing routes for workspace tasks on Claude Platform**

An administrator of workspaces, the subdivisions of a Claude Platform organization, does some jobs by clicking and some by code.

**Changing a rate limit: either route.** In the Claude Console, visit `platform.claude.com/spending/rate-limits`, choose the workspace from the **Workspace** dropdown and click **Edit** beside a model. In code, the Rate Limits API sets workspace rate limits and reads the current values for the organization and its workspaces.

**Capping monthly spend: Console steps.** At `platform.claude.com/spending/spend-limits`, select the workspace under **Workspace limits** and click **Set limit** or **Adjust limit** beside **Monthly spend limit**. Beside **Email notifications**, **Add notification** or **Edit** sets an alert for a spend amount you pick, provided that Anthropic bills your organization directly.

**Joining a request to usage data or keys: API fields.** Claude API responses name their workspace in the `anthropic-workspace-id` header. That value matches `workspace_id` in Usage and Cost Analytics API rows, and it matches `scope` on Developer API keys in the Admin API, the field holding the ID of the workspace a key is scoped to. Each field uses the default workspace's ID for the default workspace. With the Python SDK, a usage query for one ID looks like this:

```python
import anthropic

client = anthropic.Anthropic()

rows = client.beta.organization.analytics.usage.list(
    starting_at="2026-09-01T00:00:00Z",
    ending_at="2026-09-08T00:00:00Z",
    time_bucket_width="1d",
    workspace_ids=["wrkspc_01JwQvzr7rXLA5AGx3HKfFUJ"],
    group_by=["workspace_id"],
)
for row in rows:
    print(f"{row.starting_at} {row.group.workspace_id}: {row.usage.total_tokens}")
```